Check the cluster's Service CIDR before routing an MCP tunnel (research preview on Claude Platform) to MCP servers exposed as in-cluster Services. Certain managed Kubernetes distributions assign it outside the standard private ranges, which matters for upstream IP validation. The case includes the sample server, reached by setting `routes` under `gateway.config` to `echo: http://hello-mcp:9000`. In Anthropic's Helm chart, in either install mode, the value that may be needed alongside those routes is `gateway.config.upstream.allowed_ips`.